With no JavaScript runtime on the machine (neither `node` nor `bun`), the claude-api skill cannot build its usual eval report for a Claude app, and writing an HTML page by hand remains off limits. The user instead receives trace file paths and a table: one column for the case, one for the split, and each variant's mean primary metric taken over repetitions whose status is ok. These figures come from `results.jsonl` and match what `trajectory/scores.tsv` would contain. This markdown table substitutes for `report.html`, the deliverable normally shown in place of raw JSON.